Working from memory, a developer on a real-estate listing generator types the model name into a settings file as `claude-sonnet-4.6`. Every request to the Claude API then fails with HTTP 404 `not_found_error`.

A single character is responsible. The correct ID has a hyphen where the developer put a dot, and the Claude API answers a typo in the model ID with a 404. The corrected field in the request body is:

```json
{
  "model": "claude-sonnet-4-6"
}
```

To avoid this, copy exact model IDs from the models documentation instead of reconstructing them from a model's name. The Claude API also accepts aliases in the `model` field, for example `claude-opus-5-6`. If the spelling is right and the 404 persists, the ID may be retired or unavailable to the organization.